**Q: Tool names in the `web_fetch` URL source lists of `anthropic_beta_bedrock_agent` are case-insensitive, aren't they? I wrote "Web_Search".**

No, case matters. In this Anthropic Terraform provider resource, a Managed Agents agent on Amazon Bedrock, every entry in the `only.tools` and `except.tools` lists under `web_fetch.url_sources.server_tool_results` requires a `name` string. That name is compared exactly, so upper and lower case letters are different. "Web_Search" is therefore not the same name as "web_search", and each name in these lists must be "web_search" or "web_fetch".

```terraform
server_tool_results = {
  except = { tools = [{ name = "web_search" }] }
}
```

The `except` list names tools whose results do not contribute fetchable URLs, while `only` names the tools whose results do.